**Q:** My loop collects pending tool calls and replies to them in a batch once an idle event comes through. We're now using async tools with subagents in Claude Managed Agents. Can that design stay?

**A:** Change it. With async tools in a Managed Agents (beta) multiagent session, you answer each call at its own event, not from an idle. Move the reply logic into the part of your stream loop that handles the call's event.

The rest of the flow is unchanged. A subagent's request is cross-posted to the primary thread, so the session stream is the only one to watch. Reply with `user.tool_confirmation` (`tool_use_id`) for an approval or `user.custom_tool_result` (`custom_tool_use_id`) for a custom tool, and the server routes the reply by that ID.